Why does no reply text show up on a Claude Managed Agents stream (beta) while the model is writing, followed by a whole message at once? Response text is held until the model request behind it finishes, and it is then emitted as a buffered `agent.message` event. Showing the text earlier, during generation, is the job of response previews delivered as event deltas.